Seven tools are available to Claude for working with a user's FINNY account. The campaign-named pair is `list_campaigns` and `get_campaign_performance`. Three more mention uploads: `preview_prospect_upload`, `upload_prospects` and `get_upload_status`. The remaining two, `search_help_center` and `get_help_article`, refer to help content. Together they form the full tool list of the FINNY connector in the Claude marketplace.